**How a resumed session can silently stop being held to Amazon Bedrock**

No warning appears if a resumed Claude Code conversation loses its tie to Amazon Bedrock. That can follow when a host's managed settings, existing or newly added, lack what holds the session there, such as an `allowedProviders` list with only `bedrock` and `mantle`, or when the launcher starting Claude Code drops options or environment variables. Provider checks end at the first message and recur only after an edit to the host's address. Keep both in place after `/resume` on Linux or macOS SSH hosts (Claude Desktop 6.28899.6 or later).